**Q: Zoom Team Chat app says "Invalid client_id or client_secret". Fix?**

The Team Chat troubleshooting guide in the Zoom plugin for Claude (in Anthropic's knowledge-work-plugins repository) gives two causes for this error: the credentials are incorrect, or they belong to the wrong environment, development versus production. It recommends three steps, in this order. First, verify that the credentials in your `.env` file match the ones shown in Zoom Marketplace. Second, check that you are using the Development credentials rather than the Production ones. Third, if needed, regenerate the Client Secret.